A contract-drafting tool sends streaming requests to the Claude Messages API with the `thinking-binding-controls-2026-08-01` beta header. Its developer wants the `input_transformations` array for a diagnostics panel, searches the content block events for it, and finds nothing.

The array is not delivered with content blocks. Under that beta header, it is carried on the `Message` object inside `message_start`, the first event of the stream, where `content` is still empty.

It can appear in a second place. After a mid-stream server-side fallback, the final `message_delta` event carries `input_transformations` again, this time with the serving model's entries. The panel should therefore read the array at `message_start` and check the final `message_delta` too. When the array shows up there, those are the entries to display for the model that served the response.